**Is it safe to keep a proxy that edits outgoing model calls? Ours stamps `cache_control` on each request, and it has caused no trouble with self-hosted Claude Managed Agents 0.16.0.**

Working on 0.16.0 doesn't guarantee it will work afterward. When you upgrade self-hosted Claude Managed Agents from 0.16.0 or earlier, model calls from the new release to your inference provider can fail if a proxy adds `cache_control` to them.

The remedy is on the proxy side: turn off the behavior that adds `cache_control`. Do this as part of your upgrade preparation, while the old release is still running, so that the new release's calls aren't modified that way when it starts.